**No analytics access here, so my Claude API cost baseline comes from reading the code. How do I know whether it's anywhere near right?**

Hold it up against any monthly bill you know, such as a figure read off the Console. When the estimate and the bill diverge, the usual cause is multi-turn history growth: the estimate priced a single turn, while the real conversations accumulate history as they go on. Revisit chat paths and agent loops first, and measure prompt sizes later in a conversation with `count_tokens`, which returns a token count without running inference. Label the result as an estimate in your report, and take the rates behind it from Anthropic's current Pricing page.